A simple financial calculation, or work on a data pack that is already complete, falls outside what one skill in Anthropic's Investment Banking plugin is meant to handle. The jobs it does target are due diligence on mergers and acquisitions, analysis for private equity, materials for an investment committee, and bringing the financial reporting of portfolio companies onto a common standard. That skill is datapack-builder, which assembles standardized financial workbooks in Excel and lives in the anthropics/financial-services GitHub repository.